The conference website shipped, and Fatima's sidebar is crowded. She wants that Claude project out of sight but might need it again next year.

**Archive** fits. Projects, in public beta on Pro, Max, Ultra, Team and Enterprise plans, have Claude start a thread for each task, running as a cloud session or on your computer. Choosing **Archive** in the project's sidebar menu hides the project from the sidebar and archives its cloud threads. Any that were running or watching a pull request stop, so Fatima first checks that none is still doing work she needs. The project's scheduled tasks don't run while it's archived.

A thread running on her computer keeps going after the archive. To stop it, she clicks the laptop icon in the thread's header and selects **Disconnect**. The project can later be restored with **Unarchive**.